**Q: What does the response look like after I add a value to a project tag key?**

The Add Project Tag Value endpoint of the Claude Admin API, in beta for eligible Claude Enterprise organizations, returns a `BetaProjectTagValue` object with five fields. `type` is always `project_tag_value`, `value` is the value's text, and `project_tag_key_id` is the ID of the owning tag key, prefixed `tkey_`. `created_at` is an RFC 3339 datetime. `archived_at` is the RFC 3339 datetime at which the value was archived, or `null` while it is active.

```json
{
  "archived_at": "2019-12-27T18:11:19.117Z",
  "created_at": "2019-12-27T18:11:19.117Z",
  "project_tag_key_id": "project_tag_key_id",
  "type": "project_tag_value",
  "value": "value"
}
```